**Q: Our tool needs to bring back Zoom cloud recordings. I figured recovery would be a `write` scope. Is it?**

It isn't. Both recovery endpoints use the `update` action in the granular OAuth scopes reference bundled with the partner-built Zoom plugin in Anthropic's knowledge-work-plugins repository.

"Recover meeting recordings" maps to `cloud_recording:update:recover_meeting_recordings`, and "Recover a single recording" maps to `cloud_recording:update:recover_single_recording`. Which one fits depends on whether you are calling the endpoint for a meeting's recordings or the endpoint for one recording. Each scope is also listed with `:admin` and `:master` suffixes, so `cloud_recording:update:recover_single_recording:admin` and `cloud_recording:update:recover_meeting_recordings:master` are both valid entries in that reference.